Before approving a new connection, a law firm's IT manager has two questions. Could Claude overwrite or delete anything in the firm's matter system? And could a trainee use Claude to open a matter that she cannot open herself? The system is HighQ, and the HighQ plugin for Claude addresses both points in one sentence of its Claude marketplace listing: "Access is read-only and always follows your existing HighQ permissions." Read-only access means the plugin retrieves HighQ data without changing it. As for the trainee, the listing says the plugin follows each user's existing HighQ permissions, so what she can retrieve through Claude is bounded by what HighQ already allows her. Who sees which matter therefore continues to be decided by the permissions set in HighQ itself.